**Symlinked settings files in Claude Code**

A symlinked settings file is a user, project, or local Claude Code settings file that is itself a symbolic link, for example into a dotfiles repository. The file it points to is protected. In permission modes that route protected-path writes to the classifier model, such as `auto`, a write to that target prompts you instead, even when an allow rule matches. One exception applies: if the target's own path is also that of a settings file, such as `.claude/settings.json` in another folder, the classifier receives the write as it does other protected-path writes.